A sales enablement lead, Darnell, asks his developer for a catalog page that shows every Zoom Clips item the integration can list. The developer has seen permission names ending in different suffixes elsewhere in Zoom's API and wants to know which forms exist for this call.

The Zoom plugin's granular scopes reference, in Anthropic's knowledge-work-plugins repository, lists three OAuth scopes (named permissions) for the "List all clips" endpoint:

```
clips:read:list_user_clips
clips:read:list_user_clips:admin
clips:read:list_user_clips:master
```

In that reference, this is the only Zoom Clips endpoint shown with a `:master` scope. The others, such as getting, downloading or deleting a clip, stop at the plain and `:admin` forms, and the transfer endpoints are admin only. If Darnell's catalog later adds a download button, the developer will find `clips:read:download_clip` and `clips:read:download_clip:admin` listed, with no master form.